**My usual habit is `ant auth login` first. Same routine for managing telemetry destinations on Claude Models on Google Cloud (Anthropic managed)?**

No, leave that step out. On Claude Models on Google Cloud (Anthropic managed), OpenTelemetry destinations, which name the OTLP endpoints that receive your spans, are managed with your Google Cloud credentials. With the `ant` CLI, don't sign in with `ant auth login`, and clear other CLI credentials such as the `--profile` option and the `ANTHROPIC_API_KEY` variable.

The SDK and direct HTTP requests accept Google Cloud credentials too. For HTTP, such as with cURL, build the request on the base URL for organization-level routes, which ends in `/claudeOrganization/invoke`.